Anthropic's Compliance API cannot return content that an organization's retention policy has already removed. It also cannot return content that was hard-deleted through the Compliance API itself. A hard delete, issued with a `DELETE` endpoint, is permanent and has no recovery window, so anything that must be kept should be retrieved and archived before either kind of removal occurs.